**`query_database`: a sample tool for programmatic calling**

`query_database` illustrates a custom tool that Claude can call from code on the Claude API. It takes one required string, `sql`, and its description states that rows come back as JSON objects. Setting `allowed_callers` to `["code_execution_20260120"]` enables programmatic tool calling for it; this guides Claude and is not a security boundary. The definition sits in `tools` next to the code execution tool, version `code_execution_20260120` or later.

```json
[
  { "type": "code_execution_20260120", "name": "code_execution" },
  {
    "name": "query_database",
    "description": "Execute a SQL query against the sales database. Returns a list of rows as JSON objects.",
    "input_schema": {
      "type": "object",
      "properties": { "sql": { "type": "string", "description": "SQL query to execute" } },
      "required": ["sql"]
    },
    "allowed_callers": ["code_execution_20260120"]
  }
]
```